A caseworker installs a Claude add-on that comes with its own link to an outside tool, but the link never connects. Her coworker says the agency already provides some approved connections, though neither of them knows where to look.

In Claude Desktop for Claude for Government, these links are called connectors. The connectors that administrators provide appear under **Plugins > Connectors**, which is where the two of them should look. Separately, a plugin, meaning a package that adds capabilities such as skills and hooks to Claude, can declare connectors of its own. Whether those connect depends on the settings that administrators choose. Installing the plugin therefore does not guarantee a working connection, and her administrators' settings may be the reason that this one stays unconnected.